**Commercial Legal: an overview of the Claude plugin**

Commercial Legal is a plugin listed in the Claude marketplace on claude.com. Its main job is contract review. It reads vendor agreements, NDAs (non-disclosure agreements) and SaaS subscriptions and checks them against a team's playbook, meaning the positions the team holds on contract clauses. That playbook can be written for the sales side or for the purchasing side.

According to its listing, the plugin does three more things around the review itself. It keeps track of renewals and cancel-by deadlines so that they are caught before they are missed. It sends escalations to the right approver. It also translates reviews into summaries written for business stakeholders.

The listing names nine parts. Six of them are components:

- amendment-history
- cold-start-interview
- customize
- escalation-flagger
- matter-workspace
- nda-review

The remaining three are agents:

- deal-debrief
- playbook-monitor
- renewal-watcher

The nda-review component shows how the plugin divides work between lawyers and other staff. It is a reference for quick triage of inbound NDAs, sorting each one as GREEN, YELLOW or RED. The purpose of the sorting is that lawyer time goes only to the NDAs that need it. The component was built for people in sales and BD (business development), who can use it on their own before they contact the legal team.